**`tool_reference` restriction in async tools (Claude Messages API)**

`tool_reference` blocks can't appear in a running result, which is a `tool_result` with `status: "running"`, or in a late result, which is a further `tool_result` for the same call. In every other respect, the `content` of those results follows the rules for any `tool_result` block. A call that needs to return `tool_reference` blocks is answered once: the application lets the tool finish and then sends the blocks in one final result that is also the call's first result.